One more look is the price of a false FAIL, whereas a false PASS ships bugs. On that reasoning, the verification runner in Anthropic's Verifiable React workshop sample (anthropics/cwc-workshops) fails whenever it is in doubt. The sample also keeps two situations apart on purpose. Something that was observed and turned out wrong receives the verdict `FAIL`, and something that couldn't be observed receives `BLOCKED`.